**What fields will I see on each external key when I list them? I want to build a small table for our admin dashboard.**

In the example response of the Claude API's beta List External Keys endpoint (`GET /v1/organizations/external_keys`), one object in `data` has nine fields: `id`, `attachment`, `created_at`, `display_name`, `geo`, `provider_config`, `type`, `updated_at` and `user_profile_id`.

```json
{
  "id": "ekey_01SDCCSbTxrXDpWc1phhtcfK",
  "attachment": {
    "type": "attached"
  },
  "created_at": "2024-10-30T23:58:27.427722Z",
  "display_name": "prod-us-key",
  "geo": "us",
  "provider_config": {
    "kms_arn": "arn:aws:kms:us-east-1:111122223333:key/abcd1234-5678-90ab-cdef-000011112222",
    "type": "aws",
    "region": "us-east-1",
    "role_arn": "arn:aws:iam::111122223333:role/anthropic-cmek"
  },
  "type": "external_key",
  "updated_at": "2024-10-30T23:58:27.427722Z",
  "user_profile_id": "uprof_01SDCCSbTxrXDpWc1phhtcfK"
}
```

For a table, note that `attachment` and `provider_config` are nested objects here, while the other seven values are strings. These are sample values from one AWS-backed key, so treat them as an illustration and check your own responses before fixing column formats.